One Sonnet version has to serve every reseller of a point-of-sale support chat, whichever cloud they use. The chat condenses the early troubleshooting and resends the latest steps verbatim, which on Claude Platform is keep-tail compaction, a Messages API beta enabled by `compact-2026-09-04`. Sonnet coverage for it differs by version:

- Claude Sonnet 5.5 and Claude Sonnet 5 are listed on every platform that supports the feature.
- Claude Sonnet 5.6 is listed everywhere except plain Amazon Bedrock; Amazon Bedrock (bedrock-runtime) does list it.
- Claude Sonnet 4.6 is absent from plain Amazon Bedrock and from Microsoft Foundry (hosted on Azure), and listed on the rest.

Sonnet 5.5 or Sonnet 5 therefore works as the shared default across the Claude API, both Bedrock options, Claude Platform on AWS, Google Cloud (Google managed) and both Foundry hostings.